**Calling a worker read-only versus making it so**

Writing "read-only" in an agent's `description` states an intent; the tool list is what carries it out. For a research subagent in Claude Managed Agents (beta) that works in the same container and filesystem as the lead, the toolset is switched off as a whole with `"enabled": False` in `default_config`. The `configs` list then turns on three file tools (`read`, `glob`, `grep`) and two web tools (`web_fetch`, `web_search`). That five-tool setup of `agent_toolset_20260401` is the one used by the "Web researcher" worker.